# Chatting with Managed Agents through an MCP server

Claude Managed Agents are agents that Anthropic runs for you, with server-side sessions, sandboxed tools and an event stream that your app consumes. The quickstart "MCP server (TypeScript) × Claude Managed Agents", found at `managed-agents/mcp-server-typescript` in the anthropics/claude-quickstarts GitHub repository, makes those agents reachable from a chat client. It is a thin MCP server, a program that offers tools to a client, wrapped around the Managed Agents Sessions API. With it, Claude Desktop, Claude Code or claude.ai can start the agents already in your workspace and chat with them as if they were tools.

The server registers nine tools. Eight of them correspond 1:1 to Managed Agents endpoints. The ninth, `wait_for_idle`, is a shim that converts the session's SSE event stream into an ordinary request and response. One set of handlers serves both transports, stdio and HTTP.

A turn of conversation takes two tool calls. Claude, running in Desktop, Code or claude.ai, first calls `send_message` to pass a message into the session. It then calls `wait_for_idle`, which streams `…/events/stream` until the session goes idle and hands back the reply text along with the reason the turn stopped. The agent's reply then travels back to the user.

The README calls this design the "remote-control" shape: every agent that the server's credentials can reach is driven through raw session primitives, and the purpose is to operate your own workspace from a chat window. It contrasts this with a second common shape, in which one agent is published as a purpose-built tool such as `ask_research_specialist`, with per-caller keys and a continuation token for turns that outlast the client's timeout. According to the README, that second shape is the one to build when handing a single agent to other agent platforms.